The `xhigh` effort level on Claude Opus 5.5, used with no advisor model, solved 91.1% of attempts on Anthropic's internal agentic-coding benchmark of repository tasks, compared with 88.4% at `high`. Cost per attempt went from $1.38 USD to $4.11 USD. The evidence behind the two numbers differs: `high` was run five times per task, whereas `xhigh` was run once, and a setup-check failure left 369 of the 370 tasks scored. These runs took place September 19 to 20, 2026.